**Before rolling out async tools, which model settings in my Messages API request should I audit?**

Three places name a model, and all of them must support async tools once the request has the wait tool, a running result, or a late result. Each has its own 400 `invalid_request_error`, so the message tells you where to look:

* The request's own model: `does not support async tools`.
* Any model in the `fallbacks` list: `uses async tools, which that model does not support`.
* The advisor tool's `model`: `cannot be used as an advisor in a request that uses async tools`.

The API returns these errors before it calls Claude, so a supported main model doesn't make up for an unsupported fallback or advisor model.